**Choosing a credential for a tool that appoints and removes admins through the Admin API. Options?**

There are three candidates, with different results:

- **Access token from signing in with the `ant` CLI:** This works if you're an admin. When IP allowlisting is on, use the token from an address on the list.
- **Access token from a federation rule with the `org:admin` scope:** This can't manage admins.
- **API key:** This works only after an admin turns on **Allow API keys to perform sensitive actions** on the Claude Console Security page. For a personal key or service account key, the linked account must be an admin as well.

That setting has a cost: anyone who finds a leaked key can perform sensitive actions too, so turn it off once nothing needs it.